On claude.ai, the message below means that the check on a customer-managed encryption key (CMEK) failed while the key was being added:

```text
The encryption key couldn’t be added.
```

The text doesn't name a cause. Look for it among the verification failure causes for the service that holds the key: AWS KMS, Google Cloud KMS, or Azure Key Vault. **Add** on claude.ai runs the same check as **Verify** in the Claude Console and the Admin API's validate call.